**Advisor tool plus async tools: 400. Incompatible?**

My Claude Messages API request with the advisor tool worked until I declared the wait tool. I haven't even sent a running result yet.

**Answer:** The two features are compatible, but the model set in the advisor's `model` field has to support async tools. That requirement applies as soon as the request has any one of these: the wait tool (which Claude calls to pause until a slow result arrives), a running result (a `tool_result` with `status: "running"`), or a late result (a later `tool_result` for the same call). Declaring the wait tool is enough to trigger it. If the advisor's model lacks support, the request returns a 400 error, so choose an advisor model that supports async tools.